**Is there a keyboard shortcut for jumping to a setting in Claude's Organization settings? I know what it's called and don't want to open every section.**

Yes. The new Organization settings layout on Team and Enterprise plans has Search at the top of the page, and it finds a setting by name. Press Cmd+K to open it, or Ctrl+K if you are on Windows. The shortcut works on most pages, not all of them, so when it doesn't open Search, use the search box at the top directly. If your search box is in the menu and not at the top of the page, you don't have the new layout.